**Is the app really calling Claude twice?**

Browsing traces for a resume-feedback site, a developer notices that every submission lists two entries with identical names and suspects a retry bug.

There is usually just one request. With OpenTelemetry tracing on both sides, the Anthropic SDK emits a span in your application and the Claude API emits its own span, and the two share the same name. To tell which is which, look at the span kind or at `service.name`.

A second cause is possible: another library in the application may also be tracing the Anthropic SDK. Then one of the two should be switched off. To turn off the SDK's own spans, set `ANTHROPIC_OPEN_TELEMETRY=false`, or in Python do it for a single client:

```python
quiet_client = Anthropic(open_telemetry=False)
```